During a flash sale, the product Q&A widget on a sneaker store receives HTTP 429 from the Claude API, waits, tries again and recovers. The developer concludes that waiting always clears a 429 and writes the handler to retry without limit.

That conclusion covers only one of two causes. The Claude API uses 429 `rate_limit_error` both for too many requests and for a monthly spend cap. The sale-day burst was the first kind, which is retryable. A spend-cap 429 carries the same status and error type but is not retryable, so an endless loop would keep shoppers waiting for an answer that does not come.

The handler should therefore not treat every 429 as temporary. It can retry the too-many-requests case, and it should stop and alert the team when the cause is the monthly spend cap.